**What's the `iterations` thing inside `usage` on some of my Claude API responses, and can my cost script ignore it?**

Keep it in the script. When a request runs a server-side step, with compaction as one example, the Claude API itemizes that step's tokens under `usage.iterations`. For such requests, the right accounting is to sum the iterations. Reading only the top-level counts in `usage` is not enough. In practice, your logging should preserve `usage.iterations` along with the rest of `response.usage`, and your script should add up the iterations on any response that carries them. Doing so sharpens the token profile you use to decide which cost levers, such as caching or batching, are worth pursuing.